The downtime record is an output of the breakdown-diagnosis skill in Anthropic's Claude for Manufacturing plugin. It follows the contract in `shared/contracts/downtime-record.md` and has exactly the shape that the `daily-production-report` skill consumes, with no transformation between the two. An ongoing outage carries a null duration rather than zero, and the `safety_flagged` field travels with the record. Folding the diagnosis into the next production report's downtime log happens on the `daily-production-report` side of the handoff.